**Total beginner with OAuth. Can someone walk me through what a self-hosted Claude Managed Agents server does when the supplier is `oauth_exchange`?**

It gets each token for your model gateway in two steps, which suits gateways that take short-lived tokens. First, the server calls an HTTP callback that you build, at `inference.credentials.assertion.url`. The callback returns an assertion, a signed statement that's usually a JSON Web Token (JWT). Second, the server exchanges that assertion at your OAuth token endpoint, `inference.credentials.exchange.token_url`, for an access token. That access token is what goes to the gateway.

```yaml
inference:
  credentials:
    supplier: oauth_exchange
    assertion:
      url: "https://app.example.com/assertion"
      auth: { type: mtls, cert_file: /etc/callback/client.pem, key_file: /etc/callback/client.key }
    exchange:
      token_url: "https://login.example.com/oauth2/token"
      grant_type: "urn:ietf:params:oauth:grant-type:jwt-bearer"
```

The `auth` line sets how the server authenticates to your callback, here with a client certificate.